While reviewing a pull request for a travel agency's support portal, Tomás sees an embedded frame with no browser permissions listed and wonders which ones it should be granted. The frame shows the agent's view of a Zoom Cobrowse session, in which a support agent views and assists a customer's browser in real time. The example agent portal in the partner-built Zoom plugin's co-browsing guide (anthropics/knowledge-work-plugins) sets an `allow` attribute naming five features: autoplay, camera, microphone, display capture and geolocation, each followed by `*`.

```html
<iframe 
  id="cobrowse-frame"
  width="1024" 
  height="768"
  allow="autoplay *; camera *; microphone *; display-capture *; geolocation *;"
></iframe>
```

Tomás can compare the pull request with this example, which also sizes the frame at 1024 by 768 and leaves `src` to be set by script after the agent's token is fetched.